Lena switches between the terminal and the **Code** tab in Claude Desktop. In the terminal, Claude's shell commands can't read her Azure login folder, yet in a Desktop session they can, although she set `sandbox.credentials.preset` to `"standard"`.

This is known behavior of Claude Code's Bash sandbox, which restricts the shell commands Claude runs. In some sessions in Claude Desktop's **Code** tab, sandboxed commands can read the credential locations that are hidden by default, even with the preset at `"standard"`.

Which Desktop sessions hide these locations can change, so Lena should configure each location she needs hidden or readable, even if her sandboxed commands already work. In `~/.claude/settings.json` on the machine running the session, a `deny` entry for `~/.azure` in `sandbox.credentials.files` hides that folder.